**`capability_rejected: prompt_too_long`**

`capability_rejected: prompt_too_long` is the token a Claude apps gateway uses to report an oversized prompt when a cloud upstream rejects the request in the provider's own error shape. Claude Code treats it the same as `Prompt is too long`, meaning the conversation plus attached files exceeds the model's context window. Before v2.1.228, Claude Code didn't recognize the token, so auto-compact, its automatic compaction of the conversation, didn't trigger on it.